To make one Terraform module reusable across clients, a small agency that builds restaurant menu bots strips the IDs out of its provider block. The idea is that each run supplies them through the shell or a profile file instead.

The Anthropic Terraform provider doesn't work that way. It reads its `organization_id` and `workspace_id` arguments only from the provider block. `ANTHROPIC_ORGANIZATION_ID` and `ANTHROPIC_WORKSPACE_ID` are federation environment variables, and they belong to the credential. So do a profile file's settings of the same names: a profile's `workspace_id`, for example, names the workspace to sign in to.

The agency has to put the arguments back in the block:

```hcl
provider "anthropic" {
  organization_id = "00000000-0000-0000-0000-000000000000"
  workspace_id    = "wrkspc_00000000000000000000000"
}
```

On the Claude API, `organization_id` is required in every provider block and `workspace_id` is optional.